**Q: Two artifact questions for Claude Code. Can a database update delete just one field? And what happens if my connection drops mid-publish?**

Claude Code 2.1.273 improved both. On artifact database writes, an update can now remove a single field instead of rewriting the whole document.

On publishing, the improvement covers a publish whose connection drops after it has reached claude.ai. As of 2.1.273, such a publish is re-sent safely. The two outcomes it replaced were the publish failing and the publish creating a duplicate version of the artifact. The condition matters: the changelog describes a drop that occurs after the publish reaches claude.ai.